# A feature branch from first commit to cleanup: a timeline

This timeline follows one feature through the three slash commands of the Commit Commands Plugin for Claude Code, using the habits that the plugin's README recommends.

**During development.** Each time a piece of work is finished, run `/commit`, which creates a git commit with an automatically generated message. The README's tip is to let Claude draft these messages, because the commit message analysis learns from your repository's style.

**Before anything is pushed.** Read the commit message and look over the changes. The README's wording is "Always review the commit message and changes before pushing".

**When the work is ready.** Switch to `/commit-push-pr`, which commits, pushes and opens a pull request in one step. The suggested pairing is `/commit` while developing and `/commit-push-pr` at the end:

```bash
/commit  # First commit
# More changes
/commit  # Second commit
# Ready to create PR
/commit-push-pr
```

**After the merge.** Suppose the pull request is merged and its branch is deleted from the remote. Your local copy of the branch is now stale. The `/clean_gone` command deletes local branches marked as [gone], a status that branches show only once they have been deleted from the remote.

**Once a week.** The README recommends running `/clean_gone` weekly to maintain a clean branch list. If it finds nothing marked as [gone], update remote tracking and then try again:

```bash
git fetch --prune
/clean_gone
```